**How to label your cells with a public scANVI atlas model**

scANVI is the scvi-tools model trained with cell-type labels, so a scANVI reference can transfer those labels to new cells. The scArches guide in the scvi-tools skill of Anthropic's bio-research plugin shows two places to get such a reference and one function to apply it.

1. **Download from the HuggingFace Model Hub.** The `repo_id` below is a placeholder, so replace it with an actual repository.

```python
from huggingface_hub import hf_hub_download

model_dir = hf_hub_download(
    repo_id="scvi-tools/model-name",  # Replace with actual repo
    filename="model.pt",
    local_dir="./downloaded_model/"
)
atlas_model = scvi.model.SCANVI.load(model_dir)
```

2. **Or look on CellxGene.** The guide says that many datasets at cellxgene.cziscience.com provide pre-trained models, and that the dataset documentation should be checked to see whether one is available. Download the reference dataset and the model, load it with `scvi.model.SCANVI.load("cellxgene_model/")`, and then map your query.

3. **Map the query.** The guide defines a complete pipeline with this signature:

```python
def map_query_to_reference(
    adata_query,
    reference_model_path,
    model_type="scanvi",
    max_epochs=100,
    confidence_threshold=0.5
):
```

Pass an AnnData object containing raw counts and the path of a saved reference. `model_type` is either "scvi" or "scanvi". Two objects come back: the mapped AnnData and the query model.

4. **Read the labels.** Three `obs` columns are added, and only when the model is scANVI. `predicted_cell_type` holds the output of `query_model.predict()`. `prediction_confidence` is each cell's highest value from `predict(soft=True)`. `confident` is true where that value is at or above `confidence_threshold`, which defaults to 0.5.